A travel agency's planning agent needs two things: to remember each client's preferences between trips, and to call a tool the agency defined for querying its booking system. The developer wants a separate sandbox per conversation and is considering Anthropic's `cma-sandboxes` Helm chart for Claude Managed Agents (beta), which runs one pod per session on Kubernetes.

The chart meets one of the two needs. Its sandbox pods run the `ant` CLI worker, and they work with Managed Agents memory stores using the default sync settings, which covers the remembered preferences.

Custom tools are the gap: pods started by the chart don't support them. The booking lookup can't be a custom tool in these pods, so the developer has to settle that part of the design before committing to the chart.